# Code review: a search server built with the Python Agent SDK

The submitted change:

```python
from claude_agent_sdk import (
    tool, ToolAnnotations, create_sdk_mcp_server, ClaudeAgentOptions,
)


@tool(
    "search",
    "Search the web",
    {"query": str},
    annotations=ToolAnnotations(
        read_only_hint=True,
        idempotentHint=True,
        destructiveHint=False,
        openWorldHint=False,
    ),
)
async def search(args):
    return {"content": [{"type": "text", "text": f"Results for: {args['query']}"}]}


server = create_sdk_mcp_server(name="web-tools", tools=[search])

options = ClaudeAgentOptions(
    mcp_servers={"web": server},
    allowed_tools=["mcp__web-tools__search"],
)
```

**1. Allowed tool name.** The middle segment should come from the `mcp_servers` key, not from the server's `name`. A server created with `name="calculator"` and registered as `{"calc": calculator}` has its tools allowed as `mcp__calc__add` and `mcp__calc__multiply`. Here the key is `web`, so the entry should be `mcp__web__search`.

**2. `openWorldHint=False`.** That value describes a closed domain, the way a memory tool works. Web search deals with external entities, so the hint should be `True`, which is also its default.

**3. `idempotentHint` and `destructiveHint`.** The first (default `False`) says that repeating a call with the same arguments has no extra effect. The second (default `True`) says that the tool may make destructive updates. Both are meaningful only when `readOnlyHint` is `False`, so they add nothing to a read-only tool and can go.

**4. `read_only_hint`.** On the Agent SDK's `ToolAnnotations` class this is equivalent to `readOnlyHint`, but snake_case names require Python Agent SDK 0.2.140 or later. Confirm the installed version or switch to camelCase.

The requested version of the decorator:

```python
@tool(
    "search",
    "Search the web",
    {"query": str},
    annotations=ToolAnnotations(readOnlyHint=True, openWorldHint=True),
)
async def search(args):
    return {"content": [{"type": "text", "text": f"Results for: {args['query']}"}]}
```